An admin who wants to know which cap actually applies to a developer, and how much of it they have used so far this period, can read both from one Claude apps gateway response. The rows follow Anthropic's `SpendSummary` schema, one per principal per period, and each includes an `actor` object beside the cap and spend figures. Developers are identified by their OpenID Connect `sub` in `user_id`, and their last-seen identity provider groups appear in a `groups` array that the gateway adds. The admin API call that returns this is `GET /v1/organizations/spend_limits/effective`.